# How to set up a basic BM25 search in Python

This procedure follows the Claude Academy course "Building with the Claude API". It builds a lexical search, meaning a search for exact terms, with the BM25 (Best Match 25) algorithm for use in a retrieval-augmented generation (RAG) pipeline.

1. Split the text into chunks by section with `chunk_by_section`.
2. Create a `BM25Index` store and add every chunk as a document with a `"content"` key.
3. Call `store.search` with the question.
4. Loop over the results, each of which is a pair of a document and a distance.

```python
# 1. Chunk your text by sections
chunks = chunk_by_section(text)

# 2. Create a BM25 store and add documents
store = BM25Index()
for chunk in chunks:
    store.add_document({"content": chunk})

# 3. Search the store
results = store.search("What happened with INC-2023-Q4-011?", 3)

# Print results
for doc, distance in results:
    print(distance, "\n", doc["content"][:200], "\n----\n")
```

The loop prints each distance followed by the first 200 characters of the matching chunk. On the course's example document, the output listed three sections:

| Section | Distance |
|---|---|
| Software Engineering | about 0.27 |
| Cybersecurity Analysis | 0.33 |
| Methodology | 0.94 |

The first two sections both contain the incident ID, and both rank ahead of Methodology. That ordering follows from how BM25 works. It assigns more weight to rare, specific terms such as the ID, ignores common words that add no search value, and looks at term frequency in place of semantic meaning.